**`Claude Code stopped because of a problem with your sign-in or organization settings`**

In a Claude Code Remote Control session, this message says only that the sign-in or the organization settings are at fault. To find the actual problem, go to the terminal that runs this command:

```
claude remote-control
```

Look there for `Session failed:` and read the error that follows it. That error identifies what stopped the session.